A stem cell researcher wants to remove only the cells with a high share of mitochondrial counts and leave every other criterion permissive. An example in the single-cell-rna-qc skill, from Anthropic's Bio-Research plugin, does exactly this with functions from `qc_core.py`, with anndata imported as `ad`:

```python
adata = ad.read_h5ad('input.h5ad')
calculate_qc_metrics(adata, inplace=True)

# Only filter high MT% cells
high_mt = apply_hard_threshold(adata, 'pct_counts_mt', 10, operator='>')
adata_filtered = filter_cells(adata, ~high_mt)
adata_filtered.write('filtered.h5ad')
```

The metrics are calculated first. `apply_hard_threshold` then returns a boolean mask, `high_mt`, that flags cells whose mitochondrial percentage (MT%, the metric `pct_counts_mt`) is above 10. The `~` inverts that mask before it goes to `filter_cells`, so the high-MT% cells are the ones removed. The last line writes the filtered data to `filtered.h5ad`.